A small bakery chain's bookkeeper keeps some records in Excel and others in Google Sheets. She wants one AI helper that covers both, and she wants to know who builds it before she tries it.

One product that fits is Shortcut, an AI-powered spreadsheet tool. It works across Excel and Google Sheets, and it is also available as a standalone web and desktop app. Shortcut is the first commercial product of Fundamental Research Labs, a research lab focused on building more human-like AI. Anthropic's customer case study about the company, titled "How Shortcut uses Opus 4.6 to tackle complex spreadsheet work for enterprises," described the lab as two years old. The bookkeeper's mix of Excel and Google Sheets files therefore falls within the places where Shortcut works.